An associate general counsel wants her team to have a starting outline for answering subpoenas, so that nobody forgets a basic item when one arrives. She needs to know what belongs in it.

In Anthropic's knowledge-work-plugins repository, the Legal Productivity Plugin's legal-response skill generates replies to legal inquiries from templates, and it lists five key elements for a subpoena or legal process template:

- Case reference and jurisdiction
- Specific objections, if any
- Preservation confirmation
- Timeline for compliance
- Privilege log reference, if applicable

Two of the items are conditional. Objections appear only when there are some, and the privilege log reference appears only when it applies. Her outline remains a beginning even with all five in place, because the skill warns that subpoena responses almost always require individualized counsel review and that templates are starting frameworks, not final responses.